# Design note: limits for an internal Claude Tag Bundle dashboard

**Goal.** Build a tool on the Claude Tag API that lets administrators see and manage Bundles. A Bundle is a named collection of access, including repositories, plugins, credentials and domains, that gets attached to Slack channels or workspaces for Claude to use. The API is in beta and open to Claude Enterprise organizations only.

**Operations.** The Bundle endpoints support listing Bundles, getting one, updating one, attaching it and detaching it. The dashboard's actions map onto those. A read-only view needs an Enterprise Admin API key with `read:claude_tag`, while actions that make changes need `write:claude_tag`. Creating and deleting Bundles stay in claude.ai.

**Credentials.** The interface has no "reveal secret" control. The Claude Tag API offers no way to read a Bundle's secrets, since none of its endpoints include a credential's secret in a response.

**Bundles outside API control.** Certain Bundles change only in claude.ai. For these, the dashboard directs the administrator there to edit the contents.

**Shared channels.** A view of what Claude can use in a channel can't be computed from one simple rule for all channels. An attachment on a workspace also reaches that workspace's channels, public ones included, and once a channel is shared with another workspace, the set of Bundles that apply there changes. The dashboard warns users that shared channels differ.

**History.** Changing a Bundle records events in the Claude Tag Activity Feed. Administrators who want to trace a Bundle change are pointed to those events.